**curl command to archive a federation issuer?**

*Need a curl example for archiving a WIF issuer. Any JSON body?*

No body is needed. The Claude API's beta Archive Federation Issuer call, which archives an identity provider registered for workload identity federation (WIF), is an empty POST with a bearer token:

```bash
curl https://api.anthropic.com/v1/organizations/federation_issuers/$FEDERATION_ISSUER_ID/archive \
    -X POST \
    -H 'Content-Length: 0' \
    -H 'anthropic-version: 2026-10-21' \
    -H "Authorization: Bearer $ANTHROPIC_API_KEY"
```

Set `FEDERATION_ISSUER_ID` to the issuer's ID. Despite the variable name `ANTHROPIC_API_KEY`, the bearer value must be an OAuth access token with the `org:admin` scope, from `ant auth login --scope org:admin` or a workload identity federation rule. An Admin API key is not accepted.